**I edit `tools` between turns and nothing has ever errored, so my thinking blocks must be passing the prefix check. Right?**

A successful request doesn't prove that. A thinking block can fail the prefix check and still reach the model unchanged when the API doesn't enforce the check on that request.

Since September 14, 2026, such cases are visible. With the `thinking-binding-controls-2026-08-01` beta header, `input_transformations` gained a second entry type, `thinking_mismatch_allowed`, and each entry names a thinking block that failed the check but was let through. Log those entries to find edits to `system`, `tools` or earlier messages. Do this before you start enforcing the check with `prefix_mismatch_behavior`.